**A combination some Claude models refuse: no thinking, top effort**

Asking for the effort level `max` or `xhigh` while also switching thinking off is invalid on some Claude models. A request body containing the following gets a 400 `invalid_request_error` from the Claude API on such a model:

```json
{
  "thinking": {"type": "disabled"},
  "output_config": {"effort": "max"}
}
```

Turning thinking off with `"between_tools"` triggers the same limit. Without thinking, these models allow `output_config.effort` only at `high` or lower.